"Who owes me?" and "Which invoices are overdue?" are questions a GoHighLevel user might put to Claude. The answer that fits is a list of unpaid and late invoices arranged per customer and by degree of lateness, with the amounts totalled. In the Invoices & Payments for GoHighLevel plugin from MakeBox, the skill that produces this view is `check-unpaid-invoices`.